**Working with Claude Tag from PHP: versions to know**

A Claude Enterprise organization that calls Claude Tag endpoints from PHP needs `anthropics/anthropic-sdk-php` 1.3.0 (2026-10-23) or later, the release in which they first appeared. Seeing Claude Tag metrics in the analytics users and summaries reports takes a newer release, as does the Slack channel setting named `reply_mode`; both shipped on 2026-11-10 in version 1.8.0.